**`RegisterRunner auth failed`**

`RegisterRunner auth failed` appears in a line printed by a Claude Code self-hosted runner when the environment secret was revoked or mistyped. A runner is the process you deploy inside your network to serve cloud sessions for a self-hosted environment, a feature in public beta on Team and Enterprise plans. The secret is one of the items to check when a runner keeps exiting right after it starts, before you restart it again.